**Risk register: extending end-customer attribution to Amazon Bedrock**

A support-chat platform already tags its Claude API traffic with user profiles, the `uprof_` IDs that identify its end customers. It now plans to send part of that traffic through Amazon Bedrock.

**Risk 1: requests lose their attribution.** A request without a profile is attributed to no customer. The point of registering customers is that a safety enforcement action can apply to one of them instead of the whole organization. *Mitigation:* add attribution to the Bedrock path explicitly.

**Risk 2: the ID is sent in the wrong place.** The Claude API reads the `anthropic-user-profile-id` header, and application code supplies the ID through the `user_profile_id` argument that the SDKs and the `ant` CLI offer, each SDK in its own casing. Bedrock takes a top-level `user_profile_id` body field instead of the header. *Mitigation:* inspect the outgoing request body.

**Risk 3: 400 responses.** Only some Bedrock models and endpoints accept the field, and others can reject it with a 400. *Mitigation:* send it only on routes known to take it.

**Risk 4: false confidence.** A successful Bedrock response doesn't confirm that the ID matches a profile. *Mitigation:* read IDs from the customer record only, and link the AWS account to the organization that holds the profiles before sending any.

**Risk 5: profiles created per agent.** One client company has 300 support agents. It still gets a single profile, shared by all their requests. *Mitigation:* key the lookup on the company.